**A wrong description of an image: what to do next**

When Claude Sonnet 5.6 or another Claude model misdescribes a picture, the image itself is the first suspect, so check its orientation, quality and clarity. If the picture passes those checks, reworking the request with prompt engineering techniques is the next move. A Claude vision problem that survives both efforts is worth reporting, and two channels exist for that: the thumbs up/down feedback control in claude.ai and the Claude support team.